**`memory_store_id` in List Memories (Amazon Bedrock)**

`memory_store_id` is the only path parameter of List Memories, an endpoint of the Claude API beta on Amazon Bedrock. It is a string holding the ID of the memory store whose memories should be listed, and it has the form `memstore_...`. The value replaces the placeholder in the URL path:

```
GET /anthropic/v1/memory_stores/{memory_store_id}/memories
```